Five moments trigger a hook in one Claude marketplace plugin: the start of a session, the submission of a prompt, the point before a tool call, the end of Claude's response, and the point before a conversation is compacted. The matching hooks, in that order, are SessionStart, UserPromptSubmit, PreToolUse, Stop and PreCompact, and all five are included in the CoSens plugin.